**Modal, BioNeMo NIM and package mirrors after migration**

Modal connections and BioNeMo NIM connections from the standalone Claude Science app don't come over to Claude automatically. The Claude Directory has a new plugin for each: one for Modal and one for NVIDIA BioNeMo NIM. Your Modal account, images and data remain yours. Package mirror settings saved on your computer are also left behind, but a package mirror can be used in the virtual machine on your own computer.